If a connection error or a timeout interrupts `client.Messages.New()` in Go, the first failure is normally not the end of the call. The same goes for the statuses 408, 409, 429 and 5xx. With no configuration, the Anthropic Go SDK tries again as many as two times, which makes three attempts counting the original. This is the SDK's built-in retry behavior for most methods, with its count set by `option.WithMaxRetries()`. The exception is a group of create methods, including `client.Beta.Agents.New()`, where fewer errors lead to a retry.